**Q: What is Vercel's d0 and how is it built?**

d0 is Vercel's internal data science agent, maintained by the company's Chief of Software, Andrew Qu. At the time of his interview with Anthropic, the version Vercel served ran on roughly 100 skills, covering aggregation, customer metrics, product metrics and time series data. Qu arrived at that design after going through earlier phases built on sub agents and file systems. Every scenario that d0 handles is encoded as a skill. His reasoning is that once the team has done something accurately, it can capture that work and turn it into something the agent can recall later.